Returning an executed version of a Data Processing Agreement, consenting to automatic execution on a counterparty's platform, and instructing a signatory to execute all count as forms of signing for gating purposes. Signing, or telling someone to countersign for the company, is treated as the consequential step, while the review that comes before it is classed as research. This distinction defines the signing gate in `dpa-review`, a skill in the privacy-legal plugin of Anthropic's claude-for-legal repository.